One Python function in a genealogy app decides which connection object to build before transcribing old letters with Claude. It has a branch for each Amazon Bedrock integration the app has used. The maintainer, moving to Claude Platform on AWS, considers keeping one of those objects and overriding its address.

Claude Platform on AWS, where Anthropic operates the stack, has its own platform-specific SDK client, which is in beta. In Python the package is `anthropic[aws]`, and the client is created like this:

```python
from anthropic import AnthropicAWS

client = AnthropicAWS()
```

This client replaces every old branch. It stands in for `AnthropicBedrockMantle`, used with `bedrock-mantle`, and for `AnthropicBedrock` or the Bedrock/AWS SDK, used with `bedrock-runtime`. Code that came from the InvokeModel or Converse APIs of `bedrock-runtime` also needs its request and response shapes rewritten to the Messages API format.